# Design note: where our brand appears in our MCP App for Claude

Our booking tool ships as an MCP App, an interactive interface rendered within a Claude conversation. This note records which parts of the design follow the host (the Claude client that contains the app) and which parts are ours.

**Brand color is for accents and identity.** Claude's design guidelines reserve structure for the host's color tokens, meaning backgrounds, text, borders and icons. Our orange may mark a selected date or our identity in the card. The core interface uses the palette that Claude provides.

**Interface icons stay neutral.** Icons inside the app are monochromatic and outlined, and they match the host's icon color tokens. They don't take our orange. An icon should help someone understand a control without being essential to that understanding, so the calendar symbol sits beside a "Change date" label.

**The typeface comes from Claude.** At runtime inside Claude, the host client supplies Anthropic Sans through style variables. Local development is different: each developer downloads and installs the fonts from https://brand.anthropic.com/typography. The Figma Community File for MCP Apps uses both Anthropic Sans and Anthropic Serif, while the font that Claude provides at runtime is Anthropic Sans.

**Our mark can be the declared app icon.** This is separate from the icons drawn inside the interface. Claude can show an icon that our server declares, replacing the connector's icon or the listing's logo in places such as the title bar in the side panel and in full screen. Some organizations and conversations don't offer declared icons, so the design has to look complete when the connector's icon or the logo appears there.